**Full-stack dev: My workers are Python and my web tier is TypeScript. Is the package for Claude Models on Google Cloud (Anthropic managed) the same on both sides?**

The class name is shared, `AnthropicGoogleCloud`, but installation differs. Python gets it through the `google_cloud` extra on the `anthropic` package:

```bash
pip install -U "anthropic[google_cloud]"
```

```python
from anthropic import AnthropicGoogleCloud

client = AnthropicGoogleCloud()
```

TypeScript uses a dedicated npm package:

```bash
npm install @anthropic-ai/google-cloud-sdk
```

```typescript
import { AnthropicGoogleCloud } from "@anthropic-ai/google-cloud-sdk";

const client = new AnthropicGoogleCloud();
```

Both clients are in beta, and you should run the latest release of each. Watch the spelling across languages: the Python extra has an underscore (`google_cloud`), while the npm package name uses hyphens (`google-cloud-sdk`).